Individual AI agents behave dynamically, but the structure governing their communication, task handoffs and collaboration toward shared objectives can be fixed ahead of time. Anthropic's "Building Effective AI Agents" guide calls this predefined, static structure an agentic workflow. Sequential and hierarchical are the two patterns that the guide, in its chapter on common architecture patterns, identifies as the common ones for agent workflows.